**Where Anthropic accesses your Cloud Storage bucket from**

Anthropic's reads and writes to a customer-owned Google Cloud Storage bucket originate in one region, and placing the bucket elsewhere can change your network transfer costs. For this reason, Anthropic recommends creating the bucket for Enterprise Frontier Safeguards (beta) in that same region. It is a recommendation rather than a requirement, because the Claude Console's **Connect storage** dialog offers other choices in its **Google Cloud region** list and all of them work. The recommended region is `us-east5`.